To see only skills or only connectors in Claude, a user applies one of the quick filters, which narrow a list that otherwise covers plugins, skills, and connectors together. In that list, the user's own plugins come first. Both the ordering and the filters belong to the Plugins page, as Anthropic's Claude changelog describes it.